**Troubleshooting: a project is read-only in standalone Claude Design**

**Symptom.** A project on claude.ai/design opens but can't be edited.

**Likely cause.** The project has moved to Claude, and a banner at the top says so. After a move, the standalone copy is read-only for everyone.

**Fix.** Click "Open in Claude" in the banner and continue there. If Claude says "This artifact is private," click "Request access," or ask an admin in your organization when that button is missing. If the banner names someone to ask, have that person share the artifact with you.

**No banner?** You may have only view access, or your individual plan may have ended. With an ended plan, you can still move, download, or delete your own projects.

**What still works in the copy of a moved project.**
- Reading chats and comments. Open the project from the standalone home page, because a link usually opens the artifact in Claude.
- Downloading a .zip file of every file, including any that didn't move.
- For its owner on Team and Enterprise plans, using "Share" to remove people, lower their access, or turn off the link. Design systems don't offer this, and adding someone requires sharing the artifact in Claude.

**What doesn't.** Nobody can edit the copy, chat with Claude in it, upload files, add comments, or duplicate it.

**Deadline.** The remaining actions work until the standalone version closes on December 14, 2026. Originals stay there until then, and whatever is left is deleted some time afterward, per Anthropic's data retention practices. Move or download anything worth keeping before that date.